Deniz has just joined a finance team and was told to get the company's wallets into Tres Finance. He starts the conversation and says he is ready, but he has attached nothing and typed no addresses. He is unsure what is supposed to happen next.

The tres-wallets-upload skill in the TRES Finance plugin for Claude Code plans for this empty start. When the user has supplied no file and typed no wallets, the skill tells Claude to prompt them to either upload a file or use the manual table.

These are the two input methods of the skill's on-chain flow, offered as "Upload a file (CSV or Excel)" and "Enter manually in a table". If Deniz picks the file, the expected columns are `name`, `address` (or `identifier`) and `network` (or `platform`), with `tags` and `description` optional.